**"Whatever moves the target" as a scope**

"Whatever moves the target" is a valid scope for `/claude-api hillclimb`, opening every part of a Claude app to edits aimed at the eval goal. It does not remove the need for an off-limits list, which names the prompt text or code that stays untouched. The list is a hard constraint and holds even when changing an item looks likely to help. There is almost always something to put on it; a compliance disclaimer, a tone requirement and a contractually required tool are common cases.